Path limits in a Claude Tag bundle miss two things in Amazon S3 traffic: the source object that a copy reads, and the set of objects that a batch delete removes. If sessions reach S3 through the AWS identity of Claude Code's self-hosted Agent Proxy and you want both operations refused, turn on the `storage` type of block for dangerous cloud calls. The environment variable `SELF_HOSTED_AGENT_PROXY_BLOCK_DANGEROUS_CLOUD_CALLS` controls these blocks. Because they start off and work on a best-effort basis, the identity's own permissions remain the real boundary.